**Q: I'm new to this. What ends up inside the `auth_system.py` file in the test-driven development example from Anthropic's guide "Scaling agentic coding across your organization"?**

That sample file, shown as Claude Code's response, centers on a class called `AuthSystem`. Its public methods are `register`, `login`, `generate_access_token`, `generate_refresh_token`, `verify_token`, `request_password_reset` and `reset_password`. The file also defines a `User` class that holds an `id`, an `email` and a `password_hash`, along with two exceptions:

```python
class AuthenticationError(Exception):
    """Raised when authentication fails"""
    pass

class ValidationError(Exception):
    """Raised when input validation fails"""
    pass
```

`AuthenticationError` signals failed authentication, such as bad login credentials. `ValidationError` signals failed input validation, such as a malformed email address.